User profiles are a supported Claude feature on Amazon Bedrock's `bedrock-runtime` endpoint, the endpoint behind the `InvokeModel` and `Converse` APIs. Support extends to the models that accept a user profile ID. On this endpoint the ID belongs in the request body, and it should not be sent in a header.